**Avoiding one host and limiting page size together**

Long pages and unwanted hosts are separate problems, and Claude Managed Agents (beta header `managed-agents-2026-04-01`) handles both in a single config. An agent that should stay away from `ads.example.com` and take at most 50,000 tokens of fetched content into its context needs one `web_fetch` entry in the `configs` of `agent_toolset_20260401`. The host is named in `blocked_domains`, and the cap is the value of `max_content_tokens`. In Python:

```python
fetch_config = {
    "name": "web_fetch",
    "blocked_domains": ["ads.example.com"],
    "max_content_tokens": 50_000,
}
```